**Keeping a bot's workspace access in version control**

Priya runs infrastructure for a logistics startup. One of her team's automated accounts needs access to a particular Anthropic workspace, and she wants that grant written in a file that colleagues can review like any other change.

The Anthropic Terraform provider, which is in public beta and installs from the source address `anthropics/anthropic`, offers the `anthropic_workspace_service_account` resource for this. It adds a service account to a workspace with a given role, so the membership is managed as code:

```terraform
resource "anthropic_workspace_service_account" "example_workspace_service_account" {
  workspace_id       = anthropic_workspace.example_workspace.id
  service_account_id = "svac_01SDCCSbTxrXDpWc1phhtcfK"
  workspace_role     = "workspace_admin"
}
```

Running `terraform init` installs the provider from the Terraform Registry. Priya should use only `anthropics/anthropic`, the one official source address, because a provider installed from any other address could read her Anthropic credentials. During the beta, breaking changes may require updates to her configuration.